# The access file of the Discord plugin for Claude Code

The Discord plugin in the anthropics/claude-plugins-official repository connects a Discord bot to Claude Code through an MCP server. Its rules about who may reach the bot, and how the bot answers, are stored in one file: `~/.claude/channels/discord/access.json`.

The file does not have to exist. When it is missing, the plugin acts as though the policy were `pairing` and every list were empty. Under pairing, an unknown sender gets a 6-character code in reply and the message is dropped until the owner runs `/discord:access pair <code>`. A fresh installation therefore starts pairing on the very first direct message (DM).

Eight keys sit at the top level of the file: `dmPolicy`, `allowFrom`, `groups`, `mentionPatterns`, `ackReaction`, `replyToMode`, `textChunkLimit` and `chunkMode`. The first three decide who and where the bot listens.

Discord identifies users and channels by snowflakes, which are numeric IDs. The top-level `allowFrom` is an array of user snowflakes, written as strings, naming the people permitted to DM the bot. For everyone outside that array, `dmPolicy` decides what happens to their DMs; `"pairing"` is one value, and `allowlist` and `disabled` are the others.

The `groups` key holds an object listing the guild (server) channels where the bot is active. Each of its keys is a channel snowflake, not a guild ID. Leaving the object empty makes the bot DM-only, as in this excerpt:

```json
{
  "dmPolicy": "pairing",
  "allowFrom": ["184695080709324800"],
  "groups": {}
}
```

Here user `184695080709324800` can DM the bot, other DM senders go through pairing, and no guild channel is enabled.